Imagine a coding assistant on Claude Sonnet 5.6 with a narrow status line that tells the user what is happening between tool calls. Reasoning summaries would crowd it, so the assistant needs only a summary of each progress update. The Messages API provides exactly that when the thinking configuration sets `display` to `"updates"`. This value is gated by a beta header, so the request also has to include `thinking-display-updates-2026-08-18`. The other value, `"summarized"`, would add summaries of the reasoning.

```json
"thinking": { "type": "adaptive", "display": "updates" }
```